Two maintenance commands misfire on the same afternoon at a puzzle-toy manufacturer. One targets a Helm deployment that the team named `factory-link`. The other was typed from a home directory on a Docker Compose host.

Maintenance steps for a Claude Enterprise MCP tunnel follow default rules unless a step says otherwise. Helm commands assume `values.yaml` and the name `mcp-tunnel`. An install with another install name swaps that name in wherever `mcp-tunnel` appears, in every step and command. Reading the server certificate's expiry date for `factory-link` looks like this:

```bash
kubectl -n factory-link get secret factory-link -o jsonpath='{.data.tls\.crt}' | base64 -d |
  openssl x509 -noout -enddate
```

Docker Compose commands run in the install's deployment directory. The developer changes into it first, and the relative path then resolves:

```bash
sudo openssl x509 -in data/tls.crt -noout -enddate
```